RLHF (reinforcement learning from human feedback) is the additional training that separates Claude from a merely pretrained large language model (LLM), according to a reference answer in the evaluation set of the Claude Cookbook's Retrieval Augmented Generation guide (July 2, 2024, Claude 3 era). Its purpose is to make Claude more helpful, honest and capable, and better at following instructions directly. A pretrained LLM, by contrast, is trained on raw text for next-word prediction and needs more prompt engineering before it becomes useful.